**EFS organization requirement**

One requirement for Enterprise Frontier Safeguards (EFS) ignores whether an offering is promptable or non-promptable: the organization requirement. Serve all end customers (your own customers) from an external organization, and keep it separate from the one you use internally. Both kinds of offering can share it. Two cases substitute something else for the organization. Claude Models on Google Cloud (Google managed) uses a separate project, and Amazon Bedrock uses a separate account.